**Tips for political conversations with Claude: evidence and angles**

Anthropic's advice on using AI such as Claude for political conversations includes two tips about checking what you are told. One is to ask the AI to gather evidence and then examine the links yourself. The other is to try asking the same questions from different angles. Both are tactics for making sure you see all sides of an issue.